For an overview of finances kept in Xero, four subjects have their own tools in Claude's Xero plugin. Profit and loss is covered by `get_profit_and_loss`, cash position by `get_cash_position`, financial position by `get_financial_position`, and top customers by revenue by `get_top_customers_by_revenue`. All four belong to the set of 20 tools that the plugin lists in the Claude marketplace.